A ticketing marketplace lets its support agent issue refunds through a custom tool. The first draft accepts an amount, a payee and a flag saying that a manager agreed, all supplied by the agent.

For a session with async tools in Claude Managed Agents (beta, header `managed-agents-2026-04-01`), where the agent calls tools from scripts, that design trusts the wrong party. When a custom tool takes a risky step, two kinds of data should come from elsewhere. Approval records get filled from the approver, never from anything the agent sends. The step's values come from the marketplace's own records too.

In the revised design, the refund tool accepts only the refund's ID. The marketplace's code looks up the payee in its records and checks the approval that the manager entered before it pays.